**Q: The Filesystem Server example I found uses `/Users/username/Desktop`. How should those folders look on Windows?**

On Windows, write the directory paths in `claude_desktop_config.json` with doubled backslashes, as in `"C:\\Users\\username\\Desktop"`. The rest of the Claude Desktop entry for the Filesystem Server, a local Model Context Protocol (MCP) server, matches the macOS version:

```json
{
  "mcpServers": {
    "filesystem": {
      "command": "npx",
      "args": [
        "-y",
        "@modelcontextprotocol/server-filesystem@2.4.1",
        "C:\\Users\\username\\Desktop",
        "C:\\Users\\username\\Downloads"
      ]
    }
  }
}
```

Substitute your real computer username for `username`. The two paths name the directories that the server is allowed to access, so include only folders you're comfortable with Claude reading and modifying.